A real-estate listing service generates property descriptions with Claude for brokerages, running from Google Cloud. Its developer pastes the Cloud KMS key path into the storage settings draft, then notices that the settings expect a key ID instead.

Under Enterprise Frontier Safeguards (EFS), a beta feature (Preview on Google Cloud) that keeps retained prompts and responses in the platform's bucket, an optional customer key is registered with Anthropic as an external key. After giving the EFS key service access to the key, she signs in with admin access (a Console Admin API key can't save keys) and registers it with the Python SDK:

```python
client = anthropic.Anthropic()

external_key = client.organization.external_keys.create(
    display_name="efs-google-cloud-us",
    provider_config={
        "type": "gcp",
        "key_name": "projects/KEY_PROJECT_ID/locations/LOCATION/keyRings/KEY_RING/cryptoKeys/KEY",
    },
)

print(external_key.id)
```

The returned ID starts with `ekey_`. She saves it, because the data controls API takes this ID for each region the key serves.